A small animal-shelter adoption agent sees a few dozen users a day, and its developer wants the database footprint as small as possible. The first idea is a pool of two connections for the self-hosted Claude Managed Agents server.

Two is below the floor. `store.pool_max_conns` (`CMA_STORE__POOL_MAX_CONNS`) is the most database connections that one server's pool opens; its default is `24` and its minimum is `4`. The smallest valid setting is:

```yaml
store:
  backend: postgres
  pool_max_conns: 4
```

The limit belongs to each server separately. If the shelter later runs three servers with this file, their pools may together open up to 12 connections, and three servers at the default could open up to 72. The setting applies only with `store.backend: postgres`, and the value is written as plain digits.